**K8s resources YAML for one Claude Code session on a self-hosted runner?**

Put this `resources` block in the container spec of the runner, the process that executes Claude Code cloud sessions in your self-hosted environment (public beta on Team and Enterprise plans):

```yaml
resources:
  requests:
    cpu: "2"
    memory: 4Gi
  limits:
    cpu: "4"
    memory: 4Gi
```

It requests 2 CPUs and allows up to 4, while memory is 4Gi for both the request and the limit. The numbers cover one session and are a place to begin, not a requirement. Raise them if a representative build of your repository leaves no room for the Claude Code process, and multiply them by the runner's `--capacity` when that is above one.